**A pending `tool_use` blocks compaction**

A `tool_use` block that has no `tool_result` yet marks an unfinished tool round in a Claude API conversation. The assistant turn containing it has to go back to the API with its thinking intact. For that reason, integrations on models with preserved thinking (Claude Mythos 5.2, Claude Fable 5.1 and Claude Haiku 5.5 among them, whose thinking blocks are verified against the conversation as sent) never compact at this point. Compaction waits until the tool round is over.